The HTTP+SSE transport of the Model Context Protocol (MCP) was classified as Deprecated by SEP-2596, the feature lifecycle policy created 2026-04-17. The SEP named Streamable HTTP as its migration target and set the earliest removal at three months after SEP-2596 reached Final. The end of that grace period does not remove the transport automatically; removal stays a Core Maintainer decision taken during release preparation.